Four nested read-only attributes report the status of External Storage, the bucket in an organization's own cloud account that receives inference data from Anthropic. Their names are `active`, `available`, `draining` and `pending_configuration`. In the Anthropic Terraform provider, all four are grouped on the `anthropic_beta_external_storage` data source under the attribute called `status`.